**Practice problems: where does the new tool result go?**

These exercises concern async tools on the Claude Messages API, in which a slow call first gets a running result (`status: "running"`) and later gets late results. In each one, Claude's latest response was empty and your application left it out of `messages`. The last message is:

```json
{
  "role": "user",
  "content": [
    { "type": "tool_result", "tool_use_id": "toolu_07", "status": "running", "content": "Build 31 started" }
  ]
}
```

The block is the first running result for `toolu_07`.

**Problem 1.** An earlier async call, `toolu_03`, finishes. Do you start a new `user` message?

*Answer:* No. With the response omitted, the message above is still the end of `messages`, so the result goes inside it. The message has nothing for `toolu_03`, so you add the block. The same holds if the new result for `toolu_03` is a running one.

**Problem 2.** Build 31 emits compiler warnings but is not done. Can you append a second block for `toolu_07`?

*Answer:* No. A message can contain only one result for each call.

**Problem 3.** Can you put the warnings into the existing block instead?

*Answer:* No. A first running result is not the place for output. Leave the block unchanged, hold the warnings, keep waiting, and send them in the call's final result.

**Problem 4.** Claude should see the warnings before the build ends. What now?

*Answer:* Send the request again. Once Claude has responded, deliver the warnings as a late result for `toolu_07`.

**Problem 5.** Would any answer change if `max_tokens` had cut the omitted response off in the middle of a tool call?

*Answer:* No. The rules apply to any response that you leave out of `messages`.